**Q: I've got a little script that pulls the auth token for an MCP server out of `claude mcp get`. It suddenly prints `[REDACTED]`. How come?**

The command stopped showing secrets. Claude Code 2.1.346, released on December 11, 2026, changed `claude mcp get` to hide secret header values and secret environment values, such as `Authorization` tokens. A script that reads those values from the command's output receives `[REDACTED]` in their place. What you see is the intended behavior of that version, and it isn't a sign that your token has changed. Your script can no longer rely on `claude mcp get` for the secret, so have it take the token from wherever you originally keep it.